A graduate student named Tobias has three questions about paying for Claude while he writes his thesis. He wants to know how much he can use it before running into a cap, whether a different paid tier would suit him better, and where to learn about handling his subscription. He has been typing each question into a search engine separately and collecting scattered answers.

One part of the Claude Help Center addresses all three topics. The collection called "Pro, Max, and Ultra plans" covers understanding usage limits, comparing the paid plans, and managing a subscription. Tobias can go to https://support.claude.com/en/collections/5953830-pro-max-and-ultra-plans and look through the General section, or open the section named for the plan he has or is considering: Pro plan, Max plan, or Ultra plan.